Skipping a version doesn't skip this error. An integration that obliges the model to call a tool, and that jumps directly from Claude Fable 5 to Claude Fable 5.2, gets a 400 response. The rule dates from the release in between: Claude Fable 5.1 made three breaking changes, and rejecting forced tool use was one. The values responsible are `any` and `tool` in the `tool_choice` parameter, and neither is accepted by Claude Fable 5.1 or its successor.